**`CLAUDE_CODE_DISABLE_NONESSENTIAL_TRAFFIC` on Bedrock and Vertex**

`CLAUDE_CODE_DISABLE_NONESSENTIAL_TRAFFIC` limits what Claude Code sends to Anthropic. When Claude Code is configured with Bedrock or Vertex and this setting is in place, Anthropic receives essential telemetry only. Telemetry is therefore reduced rather than eliminated. In that configuration, all model API requests travel directly to the customer's own Bedrock or Vertex endpoints.